**Q: I keep hearing "Backstage" whenever Spotify's code automation comes up. What is it, and why does it matter for letting an agent loose on their code?**

Backstage is Spotify's homegrown internal developer portal (IDP). Spotify relies on it to standardize how components are built and to ensure clear ownership, which makes the engineering environment more consistent and predictable for developers and tools alike. The need comes from scale: Spotify's codebase requires constant upkeep across thousands of repositories, including language modernization, framework upgrades, dependency updates and configuration changes. Anthropic's case study on Spotify's use of the Claude Agent SDK states the principle as "You can't safely automate what you don't understand." It presents Backstage as the foundation that enabled Spotify's first major step toward large-scale automated code changes.